**Q: I iterated on an artifact maybe a dozen times in one claude.ai chat. Will I be able to go back to draft three after importing into Claude Desktop?**

No, only the last version comes over. A claude.ai import into Claude Desktop on third-party (3P) turns artifacts into files: for each artifact Claude created in a conversation, and each file Claude wrote with its file-creation tool, the final version is saved as one of the imported conversation's output files. Earlier versions aren't kept, so draft three won't be there.

A size limit also applies. Once a conversation's artifact content passes it, the remainder isn't imported, and the conversation tells you that this happened.